`MODE_ENTER` stays brief by design in Anthropic's Python example of an orchestration mode, a Claude API session switch that makes parallel subagents the default. It states the goal and then points to the Workflow tool's description, where the detailed rules are kept.

```python
MODE_ENTER = (
    "Orchestration mode is on: optimize for the most exhaustive, correct answer rather than "
    "the fastest one. Use the Workflow tool on every substantive task, sized to the problem's "
    "natural decomposition rather than the maximum the tool allows. See the Workflow tool's "
    "description for standing consent, granularity guidance, and quality patterns. Work solo "
    "only on conversational or trivial turns."
)
```